**Pipeline pattern**

The pipeline pattern, a command composition pattern in the `advanced-workflows.md` reference of the command-development skill (Anthropic's plugin-dev plugin), is a Claude Code slash command that processes output from previous commands. Its example, "Analyze test failures", reads test output and notes that `/test-all` should be run first if that has not been done:

```markdown
---
description: Analyze test failures
---

# Analyze Test Failures

## Step 1: Get test results
(Run /test-all first if not done)

Reading test output...
```